Assembly steps for flat-pack furniture come to roughly 1,500 tokens of JSON per product. The developer capped the reply at 1,600, reasoning that a small margin would do. Claude Opus 5.6 sometimes stops before the final steps of a wardrobe.

With structured outputs on the Claude API (`output_config.format`, which holds the reply to a JSON schema), the visible JSON is not the whole count. Output that isn't returned can count toward `max_tokens`, so the limit should be about twice the expected output:

```json
{ "max_tokens": 3000 }
```

The code should also read `stop_reason` before parsing. A value of `max_tokens` means the output may be incomplete, and the remedy is to increase `max_tokens`. The developer parses the JSON only at `end_turn`, taking it from the last `text` block.